**Questions from a front-end team building a chat window**

These answers concern a chat interface on top of Claude Managed Agents, which is in beta and needs the `anthropic-beta: managed-agents-2026-04-01` header. A session is created from a saved agent, and the client exchanges events with it.

*Which call does the Send button trigger?*
It triggers SendEvents, `POST /v1/sessions/{session_id}/events`. What the user typed enters the session as an event. A tool result that the client has to supply travels through the same endpoint.

*How do replies reach the screen?*
There are two read paths. StreamEvents, `GET /v1/sessions/{session_id}/events/stream`, pushes events using server-sent events (SSE). ListEvents, `GET /v1/sessions/{session_id}/events`, is for polling and returns results in pages.

*We opened the stream and see no `event_delta` events. Why?*
Live previews must be requested. Add the optional `event_deltas[]` parameter with `agent.message` or `agent.thinking`, and the stream will also carry live-preview `event_start` and `event_delta` events:

```http
GET /v1/sessions/{session_id}/events/stream?event_deltas[]=agent.message
anthropic-version: 2026-10-21
anthropic-beta: managed-agents-2026-04-01
x-api-key: <key>
```

*Can a toggle in the window switch tools for one conversation?*
Yes. UpdateSession, `POST /v1/sessions/{session_id}`, accepts `agent.tools` and `agent.mcp_servers` as a session-local override, so the change affects that session alone and other users' conversations are untouched. The session has to be `idle` at the time, so enable the toggle only in that state.